Only two items come from the applicant personally, a government ID and a selfie, and someone already identity-verified in the portal doesn't need them. The rest comes from Legal, Finance, cloud admins, Product and Security, who should hear about it early. For a typical company, Legal supplies registration country, number and date, legal name, addresses, and majority owner with any ownership record. Finance supplies one or more sourced public figures: valuation, funding raised, revenue, or employee count. All of it feeds the Verification Portal application that a Claude customer opens from a vendor's link to request zero data retention or Enterprise Frontier Safeguards (beta).